A chief of staff at a food distributor must send calendar invitations for the group that will oversee the company's AI rollout, and she isn't sure who belongs on the list. Anthropic's Enterprise AI Transformation Guide calls this group an AI steering committee and says successful change management begins with assembling one that represents critical business functions and decision-making authority. It names five kinds of members, each with a reason. The CEO or another C-suite sponsor can remove organizational obstacles. Functional leaders understand operational realities. Technology executives grasp implementation requirements. Finance representatives track ROI (return on investment) and manage budgets. Legal or compliance leaders can establish governance frameworks. She can check her draft invitation list against those five roles and add whoever is missing before the first meeting.